The offline installer for Claude Desktop matters to Claude for Government administrators whose network blocks `downloads.claude.ai`. The import from Claude for Government Web (the web app) needs Claude Desktop to download a component, so on such a network administrators should deploy the offline installer. It is described under **Installer and packaging** in the Windows fleet checklist.